Fallback credit is a Claude Platform billing feature for requests refused by safety classifiers, which some models have. When the refused request is retried on another model, the retry is billed as if the conversation had been on that model from the start. As a result, you do not pay the prompt-cache write twice.